**Q: I enabled dropping thinking blocks on Claude Fable 5.2 and my Messages API errors vanished. Any reason not to leave it on permanently?**

There is one: dropping thinking blocks can significantly increase output tokens. Under preserved thinking, which covers all API accounts on Claude Fable 5.2, the API errors when content before a thinking block (Claude's encrypted reasoning) has been modified. The opt-in avoids that error by removing the affected blocks, so the model answers without seeing the reasoning from those prior turns. Use it as a stopgap while you update your integration, not as a long-term setting. For lasting fixes, look at Compaction (beta) in place of client-side compaction, and mid-conversation tool changes (beta) for adding or removing tools without editing earlier turns.